**Agent configuration overrides and MCP servers**

Agent configuration overrides are passed when a Claude Managed Agents (beta) session is created. In a multiagent session, they can replace the MCP servers of the agent that the session runs. They also reach that agent's `self` copies, which come from a `{"type": "self"}` entry in a `predefined_agents` list and let copies of the agent do the work. Entries that reference other agents by ID are unaffected by the overrides.